**One kernel for every Agent SDK notebook**

Having one kernel that can run all the notebooks is the purpose of the uv environment in Anthropic's agent-building cookbook. Some notebooks install their own requirements in the first cell, and those work on any other kernel as well. The shared environment comes from running `uv sync` inside the project directory after cloning:

```
git clone https://github.com/anthropics/claude-cookbooks.git
cd claude-cookbooks/claude_agent_sdk
uv sync
```

That directory, `claude_agent_sdk`, is the home of the Claude Agent SDK recipes in claude-cookbooks.